Offer letters carry a person's name and their pay, and putting one at a public web address just so the DocuSign connector can fetch it is "not an option at any convenience." That judgment comes from job-post-builder, a skill in Anthropic's Small Business plugin, and it explains why the skill reaches DocuSign through the browser instead of the API. The upload happens inside the session where the user is already logged in, so the letter is never published anywhere.